# Student Questions About Claude for Law School Clinics

These answers concern Claude for Law School Clinics, a plugin for law school clinics in Anthropic's anthropics/claude-for-legal repository.

**Will it do my legal analysis?**
No. The README gives the design principle as "It accelerates the non-educational parts. It preserves the analytical work." The stated aim is to lower the time cost of what surrounds the lawyering, so that the same students and professor serve more clients and students devote more time to analysis and strategy.

**Which commands are mine?**
You run `/ramp` when the semester starts, followed by `/client-intake`, `/draft`, `/memo`, `/research-start`, `/status` and `/client-letter`. They give you starting points, never final work product.

**Which belong to my professor?**
Your supervising professor runs `/cold-start-interview` a single time to configure the clinic context, and uses `/supervisor-review-queue` to review student work if formal review is enabled.

**Can I cite what `/research-start` returns?**
Treat it as leads, not authoritative citations. The command, written `/research-start [issue]`, builds a research roadmap for an issue: statutes, areas of case law and search terms for Westlaw, the legal research service. Verifying all of it is your job.

**Does it work out my deadlines?**
It doesn't. You calculate each date from its triggering event under local rules. The `/deadlines` command tracks the deadlines that you add, rolls them up across cases, warns at 14, 7, 3 and 1 days, and flags any that are overdue.